"Dynamic workflows," "workflow," and "workflow run" look alike but name different things in Claude Managed Agents (beta). Dynamic workflows is the feature, which lets an agent write workflows and start runs. A workflow is the program, written by an agent to run many agents and combine what they return. A workflow run is the execution of one workflow. The first term refers to a capability, the second to what the agent writes, and the third to that program being executed.